A Claude Enterprise organization, the kind for using Claude apps such as claude.ai, can be administered from code through four APIs. The Admin API manages members and groups. The Analytics APIs report how people use Claude. The Usage and Cost Analytics API reports token usage and cost. The Compliance API reads activity records, chats and files. An Enterprise Admin API key manages the organization through whichever APIs its scopes cover.